A ski resort's app uses Claude for three jobs: lift-status summaries, a guest chat and an hourly internal refresh. The backend developer wants each job monitored differently and had started writing a wrapper class for every one.

The Anthropic Python SDK handles this per client through the `open_telemetry` constructor option, which controls OpenTelemetry tracing. Passing `False` makes that client emit no spans (a span is the trace record of one operation). Passing a dict configures tracing instead. Its keys include `tracer_provider`, the provider the client should use; `traces`, which holds `content_mode`; and `conversation_id`, which labels a conversation.

```python
from anthropic import Anthropic
from opentelemetry.sdk.trace import TracerProvider

provider = TracerProvider()

status_client = Anthropic(
    open_telemetry={"tracer_provider": provider, "traces": {"content_mode": "content"}}
)
refresh_client = Anthropic(open_telemetry=False)
```

The lift-status client records content through `provider`, and the refresh client produces no spans. Each job gets the client whose settings suit it.